The AirOps AI Marketing Platform states its aim in one line of its Claude Marketplace listing: "Turn AI discovery into revenue with AEO strategy, multichannel execution, and agents for marketers." The goal named there is revenue from AI discovery, and three means are given for reaching it, namely AEO strategy, execution across multiple channels, and agents built for marketers.